**Q: Before I sit down with the cim-builder skill, I'd like to have my files in order. What is it going to ask me for?**

In its first step, the cim-builder skill from Anthropic's Investment Banking plugin tells Claude to ask for the available inputs for the Confidential Information Memorandum (CIM). The list has eight items:

- management presentations
- historical financials covering 3-5 years
- the budget or forecast
- the company website and marketing materials
- customer data, anonymized if needed
- the org chart
- prior presentations or board decks
- a quality of earnings report, if one is available

The quality of earnings report is marked "if available", so the skill does not assume that one exists.